Two weeks ago, Devon submitted a bug from VS Code and has heard nothing since. His consultancy runs Claude Code on a third-party provider, and he is starting to think the report got lost.

It never left his machine. On a third-party provider, or without Anthropic credentials, the Claude Code VS Code extension doesn't send problem reports to Anthropic. With Claude Code v2.1.284 or later, it saves each submitted report as a local archive under `~/.claude/feedback-bundles/`, with known API key and token patterns redacted, and delivering it is up to the user.

Devon has two ways to get it to Anthropic. He can find the archive in `~/.claude/feedback-bundles/` and send it to his Anthropic account representative, or he can attach it to a support request.